Keeping Claude Tag Bundles attached is its own step when a Slack channel leaves Terraform management. A `removed` block with `destroy = false` for the channel resource keeps the channel in Claude Tag, but each attachment managed in Terraform is a separate resource, and destroying it would detach the Bundle. Before running `terraform apply`, give every attachment the same treatment, a `removed` block that sets `destroy = false`. The resource type to look for is `anthropic_beta_claude_tag_bundle_target`, part of Anthropic's Terraform provider for the beta, Claude Enterprise-only Claude Tag API.